**Timeline: one case's journey through round 2**

Follow `case_17` through the second round of an eval hill-climbing loop (`/claude-api hillclimb`), in which a Claude-powered app is changed and rerun on a fixed eval. Four kinds of data with fixed shapes are touched along the way.

**Before the run.** `_state.json` holds the loop state and report config for the whole flow. The round's directory, `v2/`, may get a `summary.json`, the optional header for this variant.

**The case finishes its first rep.** The runner immediately appends a line for it to `v2/results.jsonl`, which has one row per case per rep. Writing now, and not at the end of the run, means a later crash can't erase it. The verbatim transcript is saved as `v2/traces/case_17_rep0.json`:

```json
[{"role": "user", "content": "..."},
 {"role": "tool_call", "name": "web_search", "content": "..."},
 {"role": "tool_result", "content": "..."},
 {"role": "assistant", "content": "...", "thinking": "..."}]
```

Each turn has `role` and `content`, with `thinking` and `name` optional. `system` is the fifth allowed role.

**A person reviews the case.** The report draws on the row's display fields. `prompt` shows the full prompt text, and `tags[0]` is the primary grouping key within the ordered `tags`. If the row has `attachments` (`{kind: "image"|"file"|"url", ref, alt?}` items), they appear alongside the prompt. A `meta` dict, with any content, is surfaced in the transcript header.

**Between rounds.** If `case_17` is a train case, the analyzer that proposes the next change can diff `baseline/traces/case_17_rep0.json` against `v2/traces/case_17_rep0.json`. Matching both case and rep shows exactly what behavior changed.